**Q: I'm reviewing the tax-season-organizer files. I believe `reference/output-formats.md` is where the tax brackets and self-employment math are kept. Do I have that right?**

Not quite; the math is in a different file. In the tax-season-organizer skill from Anthropic's small-business plugin, `reference/calculation-assumptions.md` holds the full tax math, the 2025 bracket table, the self-employment (SE) tax walkthrough, the treatment of year-to-date (YTD) versus annualized figures, and missed quarters. The file you named, `reference/output-formats.md`, defines the document structure for both the quarterly summary and the 1099 package.

The brackets, wage base and due dates in the calculation file are 2025 figures. For a different tax year, the skill tells Claude to say so loudly before showing any number, then cite current figures from IRS.gov or ask the owner.